**Design note: a multi-user service on the Claude Agent SDK for Python**

This note records four choices for a backend that runs agent sessions for many users.

**Storage.** Transcripts go to Postgres through a `SessionStore` adapter. The `SessionStore` protocol came in version 0.1.64 with the methods `append`, `load`, `list_sessions`, `delete` and `list_subkeys`, along with transcript mirroring via `--session-mirror` and resuming a session from a store. We start from the Postgres reference adapter (`asyncpg` with jsonb rows) that 0.1.64 placed under `examples/session_stores/` next to the S3 adapter (JSONL part files) and the Redis adapter (RPUSH/LRANGE lists plus a zset index). None of the three was shipped in the wheel, so the file is copied into our repository. `InMemorySessionStore`, the reference implementation, is our model for reading the protocol.

**Session identity.** The service chooses its own session IDs through the `session_id` option on `ClaudeAgentOptions`, added in 0.1.52. That version also gave `ClaudeSDKClient` a `get_context_usage()` method, which we use to report context window usage by category.

**Prompt caching.** Working directory, memory and git status are per-user dynamic sections of the system prompt. Version 0.1.57 added `exclude_dynamic_sections` to `SystemPromptPreset`, which moved those sections out of the system prompt and so enabled prompt cache hits across users. We turn it on.

**Tracing.** Version 0.1.60 began propagating W3C trace context (`TRACEPARENT`/`TRACESTATE`) to the CLI subprocess, connecting SDK and CLI traces end-to-end. Propagation depends on an OpenTelemetry span being active, and the support is an optional install:

```
pip install claude-agent-sdk[otel]
```

The newest of these features sets our minimum SDK version at 0.1.64.